Scheduled deployments are the Claude Managed Agents feature for scheduled execution. They provide recurring agent runs on a cron schedule. Claude Managed Agents is Anthropic's beta, pre-built agent harness for long-running tasks and asynchronous work, and scheduled execution is one of the workload needs that it is best suited to, next to long-running execution and stateful sessions.